**Q: Checking my reading of the Ankra plugin for Claude: `/ankra-ship-service` gets my repo's code deployed, and `/ankra-promote` is the separate step for moving to production. Yes?**

A: Yes, that is how the two commands divide. `/ankra-ship-service` ships the code in the current repository to a live, verified deployment on Ankra Pipelines and wires day 2. `/ankra-promote` promotes a verified change from dev or staging to production across one or many clusters. The first starts from code in a repository, while the second starts from a change that has already been verified in dev or staging.